Mechanics using a car-repair assistant sometimes want a brief torque figure and sometimes a full procedure. Fearing that any settings change would break the ongoing conversation, the developer starts over with the entire history whenever the reply length or stopping rule changes.

That restart is unnecessary. The assistant uses message threads, a Claude API beta (header `message-threads-2026-08-12`) where later requests send only new messages. Fields in the free group can differ from turn to turn: `max_tokens`, `stop_sequences`, `stream`, `metadata`, `service_tier`, and other fields that the message threads documentation doesn't name.

One continue request can therefore set `max_tokens` to 256 without streaming, and the next can set it to 1024 with `stream` on and different `stop_sequences`. The freedom doesn't extend to fixed fields such as `model`, `thinking` or `output_config`, which must match the create request, or to `system` and `tools`, which are create-only.